A reader of an Anthropic Cookbook audit first sees the overall score with two or three key strengths and two or three critical issues, under the heading Executive Summary. After that come short, example-backed justifications for every dimension (Detailed Scoring), an ordered and actionable list of fixes (Specific Recommendations), and notebook excerpts paired with concrete improvements (Examples & Suggestions). This layout is the report format prescribed by the cookbook-audit skill in the anthropics/claude-cookbooks GitHub repository.